**We'd like one Terraform configuration for both our Claude organization setup and our Managed Agents. The workspace is already there. How do we handle two different credentials?**

Declare two blocks for the beta `anthropics/anthropic` provider. The second gets `alias = "admin"`, `organization_id` and a `profile` naming your organization-level profile, such as `admin` from an `org:admin` login:

```hcl
variable "organization_id" {
  type = string
}

provider "anthropic" {
  organization_id = var.organization_id
}

provider "anthropic" {
  alias           = "admin"
  organization_id = var.organization_id
  profile         = "admin"
}
```

Set `provider = anthropic.admin` on each organization resource and data source. Managed Agents resources use the unaliased block, which needs a credential acting in one workspace. This pattern is for the Claude API and assumes that the workspace already exists.